An IT administrator, Folake, gets a vague ticket: "Claude Code isn't using my setup." She would normally ask the developer to send every configuration file, then work out by hand what is active.

Claude Code can report the live state itself, with one in-session command per area. `/hooks` shows the active hook configurations. `/mcp` shows connected MCP servers and the status of each. `/permissions` shows the resolved allow and deny rules currently in effect. `/status` shows which settings sources are active, and says whether managed settings are in effect.

Folake can match the command to the complaint. A missing external tool points to `/mcp`, an action that was unexpectedly allowed or refused points to `/permissions`, and a question about whether managed settings apply on that machine is answered by `/status`.